One synthetic test case is done for Oleksandr's gym-membership support bot, and he wants a second one that covers different ground.

The Claude Cookbook's Python notebook "Generate synthetic test data for your prompt template", which runs `claude-sonnet-5-5`, feeds earlier cases back in. After parsing a response into `extracted_variables`, a dictionary of template variable names and their generated values, the notebook adds it to the example list. The next call to the notebook's `get_test_data` helper receives that list:

```python
USER_EXAMPLES.append(extracted_variables)
result = get_test_data(prompt_template, USER_EXAMPLES, planning_text)
```

`planning_text` is Claude's stored plan for realistic values. Because the list now holds a case, Claude uses the existing example when generating the new one. The aim is an interestingly different test case, though this is hoped for and not guaranteed, so Oleksandr should compare the new case with the first.